**Q: Claude is hooked up as an OIDC connection in WorkOS, and WorkOS expects RS256 while the ID tokens are ES256. I don't write the verification code myself, so what can I even change?**

The fix is a setting in WorkOS. Open the OIDC connection, go to its **Advanced settings**, and set the WorkOS **ID token signing algorithm** to ES256. That matches the ES256 signature that Anthropic puts on ID tokens from Sign in with Claude (in beta) until an app is switched to RS256. The Claude Console has a field with the same name on your app's **Settings** tab. The WorkOS field controls only what WorkOS accepts, while the Claude Console field controls how Anthropic signs. WorkOS covers its setting at https://workos.com/docs/integrations/oidc.